Bare `COUNT`, `RATE_SUM`, `RATE_AVG`, `RATE_MAX` and `CONCURRENCY` are not allowed when querying an OpenTelemetry metrics dataset in Honeycomb. The restriction is one of the ways in which the rules for metrics datasets differ from the rules for trace/event datasets. This guidance comes from the Honeycomb plugin for Claude, specifically from its skill named `metrics-queries`.